**Q: Which Claude Code hook event corresponds to a tool needing approval?**

That is `PermissionRequest`. Claude Code fires this hook event when a tool call needs a permission decision. As with other hooks, your handler receives JSON context about the event, on stdin for a command hook or as the POST request body for an HTTP hook.

Two neighbouring events are easy to confuse with it. `PreToolUse` fires before a tool call executes, while `PermissionRequest` is tied specifically to the need for a permission decision. `PermissionDenied` fires when auto mode denies a tool call. To react at the point where permission is being decided, pick `PermissionRequest`.